**If we wait long enough, will `oauth_conditional_access` eventually refresh from `not_attested` to something real?**

Waiting won't change it. In claude.ai Security posture, `oauth_conditional_access` is a manual control, so no automatic check stands behind it. Anthropic cannot read the setting for a manual control, for example because it lives in another vendor's console, and a person decides the result instead.

That person records an attestation, a statement of how the organization stands on the control, on the Security posture page. The choices are Completed, Accepted risk, and Failed. Until an attestation is in effect, the manual control's result is `not_attested`, and it goes back to `not_attested` whenever the attestation stops being in effect.